# Worked example: one local eval session for a Claude Code plugin

Priya maintains a plugin with four eval cases, each a prompt with graders. From the plugin root she runs:

```bash
claude plugin eval . \
  --runs 5 \
  -j 4 \
  --scaffold \
  --keep-temp \
  --allow-real-servers \
  --output-dir ./eval-out \
  --no-publish \
  --disallow-tools Agent TaskStop
```

`--runs 5` asks for five runs per case per arm, an arm being the with-plugin or the no-plugin variant. With two arms that makes 40 runs. Had she omitted it, each case's `runs` value would apply, or 3 where none is set.

`-j 4` lets four agent runs proceed together; the range is 1 to 8 and the default is 1. Results keep case order. The runs share her account's rate limit, so she saves waiting time without exceeding that limit.

`--scaffold` executes each case's `scaffold_script`, and `--keep-temp` retains every sandbox directory and prints its path for inspection. Both are off by default.

Mocks stay in the default `record` mode, which answers MCP tool calls from mocks and saves agent-mock answers for replay. `--allow-real-servers` additionally starts real servers that lack a mock, though their tools need an `--allow-tools` grant before Claude can call them. `--mocks off` would ignore mocks and start all the real servers.

`aggregate-result.json` and `report.html` go to `./eval-out` instead of `<eval dir>/results/<timestamp>/`, and `--no-publish` keeps the report local. `--publish-report` would publish it even where it normally stays local, such as a run a Claude Code session started.

The last option, available from Claude Code v2.1.299, removes `Agent` and `TaskStop` everywhere. She sees both names after `Removed from Claude's tools in every case`.